**Q: I've heard Anthropic's healthcare repo comes with a protocol template. What is it, and what's at the back end of it?**

The clinical-trial-protocol skill in Anthropic's GitHub repository anthropics/healthcare includes an asset called `FDA-Clinical-Protocol-Template.md`. It is a suggested format for Phase 2 and 3 clinical trials funded by the National Institutes of Health (NIH) and conducted under a Food and Drug Administration (FDA) Investigational New Drug (IND) or Investigational Device Exemption (IDE) application. Its closing parts include 10.1.12 Conflict of Interest Policy, 10.2 Additional Considerations, 10.3 Abbreviations, 10.4 Protocol Amendment History and 11 References. The template notes that it is just one piece of the information required for an IND or IDE submission.